**Q: Tres Finance commit came back with status false. What's Claude supposed to do?**

The tres-data-collection-commit skill, in the TRES Finance plugin for Claude Code, tells Claude to treat `status == false` from the `triggerCommit` mutation as a failure. That value means the attempt to trigger the commit, Tres Finance's on-chain data collection run, did not succeed. The skill has Claude show the returned `message` string verbatim, so you see the exact text that Tres sent. It then tells Claude to offer three next steps: re-run the commit, check the wallet configuration, or contact support if the error is opaque.